A monitoring script at a beekeeping-log app raises an alert whenever a file leaves the AWS bucket earlier than the configured lifetime of 1,000 days. It fires again and again, always for summaries.

The script applies one clock where customer-owned storage on Amazon S3 for Enterprise Frontier Safeguards (beta) has two. `ReviewExpiryDays` (`review_expiry_days` in Terraform) is the number of days after which Safety Case files and the team's responses expire. A summary expires after 28 days if that comes sooner, and its earlier version lasts at most 3 days. Other files that expire, get replaced, or get deleted remain as an earlier version for the `ReviewExpiryDays` number of days again, which here means another 1,000.

The developer gives summaries their own rule in the script, using the 28-day and 3-day limits.